`issuer` and `subject` make up the `principal` object that a self-hosted Claude Managed Agents server sends to your `oauth_exchange` assertion callback, the HTTP endpoint whose signed assertion becomes a short-lived model gateway token. Together they identify the caller that created the session. When that caller came through single sign-on, `issuer` equals the caller's `issuer_url` and `subject` is the caller's subject. When the session was created with the server API key, the object has fixed values:

```json
{"issuer": "cma", "subject": "server"}
```